**I'm new to Claude Managed Agents. I declared my MCP server on the agent, but I can't find a field for its token. Where do the credentials go?**

They go in later, when you start a session. In Claude Managed Agents (beta), the agent definition lists Model Context Protocol (MCP) servers by name and URL, with no tokens. Authentication comes from vaults. A vault is a collection of credentials that you register one time and afterward point to by its ID.

Pass those IDs in the `vault_ids` parameter at session creation. Several SDK languages spell the parameter differently:

| Language | Parameter |
| --- | --- |
| Java | `vaultIds` |
| PHP | `vaultIDs` |
| C# | `VaultIds` |
| Go | `VaultIDs` |

Because of this split, reusable agent definitions stay free of secrets, and every session can bring its own credentials.